Three words describe where a user profile (a platform's registered end customer in the Claude API) stands in one of Anthropic's programs: `active`, `pending` and `rejected`. Their meaning depends on the program and is stated by that program's `status` field. In Enterprise Frontier Safeguards, for instance, `active` means Anthropic has approved the entity for the program, not that any one feature is approved. The beta User Profiles API names this three-value type `BetaUserProfileProgramStatus`.